**The continue request for a paused turn on a message thread**

A continue request resumes a paused turn on a Claude API message thread under the Resumable Messages beta. It continues from the latest paused response, has empty `messages`, carries the resumption token, and leaves `system` and `tools` out:

```json
{
  "model": "claude-opus-5-6",
  "max_tokens": 32768,
  "messages": [],
  "thread": { "type": "continue", "previous_message_id": "msg_01XFDUDYJgAACzvnptvVoYEL" },
  "resumption": { "type": "enabled", "token": "Er0BCkYIBxgC..." }
}
```

Every request of the thread needs two beta headers: `message-threads-2026-08-12` and `resumption-2026-10-08`.